The retrieval-augmented generation (RAG) implementation in the Claude Academy course "Building with the Claude API" runs in five steps. First, it chunks the text by section. Second, it generates an embedding, a numerical representation of text, for each chunk. Third, it creates a vector store and adds each embedding to it. Fourth, it generates an embedding for the user's question. Fifth, it searches the store to find the chunks most relevant to that question. The course works through these steps in Python.